`starting_at` selects the single day that the Claude Code Analytics API reports on. Write it as YYYY-MM-DD; the value stands for UTC midnight on that date.

```
https://api.anthropic.com/v1/organizations/usage_report/claude_code?starting_at=2025-09-08
```

This request returns metrics for September 8, 2025 in UTC. Every date the API uses is in UTC and not local time, including the `date` field on each record, which comes back here as `2025-09-08T00:00:00Z`.